**I'm new to rolling out Claude Desktop on 3P at a fairly ordinary company. Which of the security profiles should I begin with?**

Start from the Standard profile, which is recommended for most enterprise deployments of Claude Desktop on third-party (3P). A security profile is an example set of configuration keys that you adjust for your environment. Under Standard, telemetry stays on so that Anthropic can diagnose issues, and auto-updates stay on so that Anthropic can ship fixes. Users can also extend Claude Desktop with their own connectors. The other two examples are stricter: Restricted suits regulated environments that must control what users connect, and Locked down suits air-gapped or maximally restricted ones. Whichever you pick, add the inference-provider keys for your cloud.